A developer on an accounting product receives a folder from a colleague that teaches Claude to tidy up expense spreadsheets. It includes a Python file, and the description says it only reformats columns. The developer skimmed the description and is tempted to approve it.

The folder is an Agent Skill, a directory with a `SKILL.md` file and bundled resources. Scripts in a Skill's directory, matching `*.py`, `*.sh` or `*.js`, count as a High-concern risk in enterprise review because they run with full environment access.

Before deployment, the reviewer should verify that the script's behavior matches its stated purpose. That means running the Python file in a sandboxed environment and confirming that its outputs align with the Skill's description. If a script described as a column formatter produces something unrelated to formatted columns, it hasn't passed this step of the review checklist.